**Troubleshooting: user profile IDs on Amazon Bedrock and Claude Models on Google Cloud (Google managed)**

This entry covers requests to Claude that carry a user profile ID, the identifier that attributes a request to one of your end customers. Cloud platforms don't treat the ID uniformly. Some of them check it on every request, so behavior seen on one platform may not carry over to another.

*Symptom: a `400` on Claude Models on Google Cloud (Google managed).*
One cause to rule out is a badly formed ID, which this platform rejects with a `400`. Inspect the value sent in the `anthropic-user-profile-id` header and compare it with the ID of the profile you created.

*Symptom: a `400` on Amazon Bedrock.*
The same cause applies, with a condition: Amazon Bedrock answers a malformed ID with a `400` on those requests that are able to carry a user profile ID. Here the ID goes in the request body as `user_profile_id`, so look there.

*Symptom: requests for one end customer are refused while the ID looks correct.*
Check whether that user profile has an open restriction or ban. Either platform can refuse requests made for such a profile.

*Symptom: no error, but you doubt that the ID is right.*
The absence of an error settles nothing on these two platforms. Amazon Bedrock and Claude Models on Google Cloud (Google managed) can return a successful response without that response confirming that the ID matches a profile of yours. Verify the value against your own record of the profiles you created.